**Is there a direct URL for the new-workspace form in the Claude Console? I want to link it from our wiki.**

Yes: `platform.claude.com/settings/workspaces/new`. It's the page that opens when you click **Create workspace** on the Workspaces page at `platform.claude.com/settings/workspaces`, which is where workspaces are created and managed. On the form, you type a workspace name, select a color that helps identify the workspace visually, and click **Create workspace** to finalize.

Add a note beside the wiki link that only organization admins can create workspaces, so organization users and developers should send their request to an admin.